**Q: Shape of the `TaskCreate` result in the Claude Agent SDK? Same in Python and TypeScript?**

Yes, the shape is the same. When Claude creates a todo with the `TaskCreate` tool, Claude Code puts the structured output in the `tool_use_result` field of the user message carrying the `tool_result` block. It looks like this, with `description` optional:

```text
{ task: { id, subject, description? } }
```

For TypeScript, this object is documented as `TaskCreateOutput`. In Python, the field is a plain dict of the same shape, so you read `task` and then `id` as dictionary keys. The ID is nested under `task` rather than at the top level, and you need this output to get it because the `TaskCreate` input doesn't include the assigned ID.